**A refresh button that works for only half the team**

Amara built an MCP server that returns a test-results panel with a button to reload the data. Her teammates open it in Code sessions in Claude Desktop on 3P. The button works for some of them and does nothing for others.

The panel is an MCP App widget from a server that Claude Code connects itself, in a Code session on the device or in WSL. In Claude Desktop 20.3155.0 or later, the widget can call the tools of its own server, also without a click from the user. Before that version the widget can't call tools, so Amara compares app versions first.

Claude Code applies its permission rules, the session's permission mode, and hooks to each call. A call that a rule or the mode allows runs without a prompt.